**Moving a federation rule to a different workspace**

How you change a Claude API federation rule's workspace depends on how many workspaces it is enabled for. With several, go through the `/federation_rules/{federation_rule_id}/workspaces` sub-resource, because a direct swap returns a 400 error. With a single workspace, one update can put a new workspace in place and drop the old enablement. That swap is done by sending `workspace_id` in the body of Update Federation Rule, `POST /v1/organizations/federation_rules/{federation_rule_id}`.